**`work.poller()` on the host, `handle_item()` in the sandbox**

`client.beta.environments.work.poller()` and `EnvironmentWorker.handle_item()` are the two halves of a per-session setup for self-hosted Claude Managed Agents (beta) in the Python SDK. The poller lives on the host, holds the environment key, and claims sessions from the work queue. `handle_item()` lives in the sandbox and authenticates with `ANTHROPIC_WORK_SECRET`, the claimed work item's per-session secret. Their clients differ accordingly:

```python
# Host
async with AsyncAnthropic(auth_token=environment_key) as client: ...

# Sandbox
async with AsyncAnthropic() as client: ...
```

Your launcher connects the halves. It forwards the secret and never forwards the environment key or your API key.